**Q: I'm building a Cloud Audit Logs alert for edits to our Claude data retention settings. Which edits won't it see?**

On Claude Models on Google Cloud (Anthropic managed), several changes made on the Claude Console's Data retention page never reach Cloud Audit Logs, so an alert built there can't fire on them:

- changes to storage destinations
- changes to the policy for new workspaces
- changes to a workspace's storage
- changes to a workspace's encryption key
- changes to a workspace's Anthropic Human Review setting

The list matters for Enterprise Frontier Safeguards (EFS, in beta), since the Data retention page is where you add your bucket and key, and where you can select storage and a key for an EFS workspace. A missing log entry doesn't prove that those settings stayed the same.